**Worked example: filling in part of a `design-handoff` spec**

The `design-handoff` skill, part of the design plugin in Anthropic's anthropics/knowledge-work-plugins repository, gives Claude a Markdown output template titled "Handoff Spec". Its sections, in order, are Overview, Layout, Design Tokens Used, Components, States and Interactions, Responsive Behavior, Edge Cases, Animation / Motion and Accessibility Notes.

Consider two sections that carry visual specifications, the area the skill defines as exact measurements (padding, margins, widths), design token references (colors, typography, spacing), responsive breakpoints and behavior, and component variants and states. This excerpt fills in the `spacing-md` value and the mobile row for illustration:

```markdown
### Design Tokens Used
| Token | Value | Usage |
|---|---|---|
| `spacing-md` | 16px | Between sections |

### Responsive Behavior
| Breakpoint | Changes |
|---|---|
| Desktop (>1024px) | [Default layout] |
| Tablet (768-1024px) | [What changes] |
| Mobile (<768px) | This collapses on mobile because users primarily use one-handed |
```

The token table has three columns: token, value and usage. Under the principle "Use tokens, not values", the spec refers to `spacing-md` and not to `16px`.

The responsive table uses the template's three breakpoints: desktop above 1024px, tablet from 768 to 1024px, and mobile below 768px. The tablet placeholder still has to be completed, because the principle "Don't assume" warns that a developer will guess at whatever is left unspecified.

The mobile row borrows the skill's own example for "Describe the why", a principle which holds that stating the reason for a decision helps developers make good judgment calls.